Claude can act as a person on a website once that person has signed in to it and returned the browser without signing out. The signed-in state carries on within the chat or task where the sign-in happened. Anyone who doesn't want Claude acting as them needs to sign out before control returns. This is how sign-ins work in the cloud browser, a beta browser hosted on Anthropic's servers that is gradually reaching Pro, Max, and Ultra plans.